**How is the proxy's certificate tied to the CA I registered?**

*New to X.509 details. I've registered a CA on an MCP tunnel and now need to issue the cert the proxy serves. What has to link the two?*

Two things link them. First, the server certificate, which the MCP tunnel proxy presents during inner TLS, must be signed directly by a CA that is registered on the tunnel. Intermediates are not allowed, so a chain with another authority between the registered CA and the server certificate doesn't qualify. Second, the server certificate must carry an `AuthorityKeyIdentifier` extension, and its value must match the CA's `SubjectKeyIdentifier`. Compare those two values after issuing. These rules concern certificates from your own PKI for MCP tunnels on Claude Platform, which are in research preview.